**I assumed a group spend limit in Claude Enterprise was one pot of money the team shares. Our data team has a fixed monthly budget, but two people use far more than the rest. Did I misunderstand?**

Yes, those are two different controls. A group spend cap gives each member of the group the same individual limit, so nothing is shared between them. What you're describing is a pooled group budget: one monthly amount for the whole group, which every member draws from. A team with a fixed budget and uneven usage across its members, like your data team, is exactly the case pooled budgets are meant for in Claude Enterprise.